# What happens to users' model choices when the default model changes in Claude Desktop on 3P

In Claude Desktop on third-party (3P), the `inferenceModels` key lists the models in the picker, and its first entry is the default model. Unless `alwaysStartWithDefaultModel` is `true`, the app remembers the model that a user picks and starts new work from it.

From version 20.12914.0, moving another model to the top of `inferenceModels` overrides those remembered choices a single time. The replacement happens no later than the user's next start of Claude Desktop, and the user is free to pick a different model afterwards. If the change arrives on a device before the user has started that version, nothing is replaced.

Four kinds of choice survive the change:

- **Another model family.** When the old and new defaults share a family, as with a newer Sonnet model replacing an older one, users on an Opus or Haiku model stay there.
- **Another region or gateway route.** An `eu.anthropic.` choice remains when a `global.anthropic.` model becomes the default.
- **A custom name.** A gateway alias such as `claude-smart`, or an application inference profile, is kept.
- **Projects and Code folders.** New work starts on the model last picked on the project's page or in the folder. The model saved for new projects in **Settings** stays too.

Scheduled tasks need separate attention. A task saved with **Default model** can move to the new default on its next run, and that can cost more. In the Claude tab, such a task follows the user's own model choice unless `alwaysStartWithDefaultModel` is `true`, so it keeps its model whenever that choice is one of the survivors. Picking a specific model inside the task holds it on that model.